**Q: I'll be refining our "Ask the Company" agent in Claude Cowork for a while. How do I keep the service catalog and our rules attached to it as it changes?**

Create a project from the agent's working folder. The working folder is the single folder holding your reference files, such as the service catalog export, team directory, glossary and onboarding doc, which you give Claude access to in the Claude desktop app.

Making a project from that folder keeps the catalog and your ground rules attached as the agent evolves. For example, if your files live in `Platform / ask-company`, create the project from that folder and continue your work on the agent there.